**From $2.29 to $0.0667 for the same 41 tool calls**

Token cost for one question dropped from $2.29 to $0.0667 in a Claude Academy demo on claude-sonnet-5, recorded in September 2026 at that month's prices. Requests fell from 42 to 3 and input tokens from 1,124,799 to 28,486, while the number of tool calls stayed at 41. The expensive run used a classic loop with one tool call per response. The cheaper run had Claude write a script that received the tool results, using the Claude API feature programmatic tool calling. The token figures exclude code execution time, which is billed separately, and results may differ on newer models.